**`eager_input_streaming`**

`eager_input_streaming` is a setting on a tool definition that gives a token-level stream of the tool's arguments:

```
eager_input_streaming: true
```

Without it, each top-level argument of a tool call buffers on the server for validation. For a presentation tool (a UI component the model calls as a tool), the sub-components therefore arrive in steps even with streaming on, which affects perceived latency. Anthropic's commerce agents guide of September 2, 2026 describes this streaming granularity as the tradeoff of making UI components tools, and warns that the setting skips the buffering and with it the server-side schema guarantee.